`inputRequests`, in the Tasks extension of the Model Context Protocol (MCP), holds a task's in-progress server-to-client requests. These carry elicitation and sampling payloads from the server, through the client, to the user or the model. SEP-2663 (created 2026-04-27) says hosts MUST apply the same trust model to these payloads as they would to standard elicitation and sampling requests. Arriving inside a task earns a payload no extra trust, because a task is not a higher-trust channel.